**Working with a single service account in the Claude API**

To read one service account, a caller sends `GET` to `/v1/organizations/service_accounts/{service_account_id}`, and to change it, `POST` to the same path. Archiving appends `/archive` and also uses `POST`, giving `POST /v1/organizations/service_accounts/{service_account_id}/archive`. An Admin API key works for none of them: the credential has to be an OAuth access token scoped to `org:admin`, from `ant auth login --scope org:admin` or a workload identity federation rule. The Claude API beta reference calls these operations Get Service Account, Update Service Account and Archive Service Account.